**Q: Doesn't every skill in the Claude for Financial Advisors plugin load the `providers/` files at startup, the same way it gets partials?**

It doesn't. Partials, the shared passages in `partials/`, are attached when a skill loads, but nothing in `providers/` is. Provider files in Anthropic's plugin describe what is particular to asking one provider's system, and the contributing guide lists three occasions on which they are read: when a skill reads that provider, when it shows a source that provider cited, and when it shows what the provider offers once connected. The guide says they are read "at no other time."